Claude Opus 5.5, Claude Fable 5.1, and Claude Sonnet 5.5 were all added to the supported models of one Claude Platform research preview on the same day, October 1, 2026. The feature in question is Dreams. A team that has moved to one of these three models can therefore select it when working with Dreams.